A placeholder, `<specify NIH Institute or Center (IC) >`, marks where a National Institutes of Health Institute or Center is to be named so that its Terms and Conditions of Award bind the trial. Those terms are listed together with International Conference on Harmonisation Good Clinical Practice (ICH GCP) and applicable US Code of Federal Regulations. Completion of Human Subjects Protection and ICH GCP Training is affirmed for all personnel involved in the study's conduct. This wording is the second of the two template compliance statements in Anthropic's clinical-trial-protocol skill (anthropics/healthcare).